**Which beta headers belong on a compacting message thread?**

*I currently send `message-threads-2026-08-12`, `compact-2026-01-12` and `task-budgets-2026-03-13`. Fine?*

Send the first two on every request of the thread, and remove the third. On a Claude API message thread that uses the `compact_20260112` edit, the task budgets header might cause the `compaction` block to carry a value in `encrypted_content`. When you put such a block in a create request, the API serves the request but doesn't store it, so you have no new thread to continue.

If the conversation does need task budgets, give up the thread instead of the budget: send the conversation without `thread`.